**How each MCP tunnel credential stops working**

A Docker Compose deployment of MCP tunnels on Claude Platform (research preview) depends on several values, and each can become unusable for a different reason.

*Expiry of the identity token.* With programmatic access, the setup component (the `setup` service) authenticates through Workload Identity Federation using `ANTHROPIC_IDENTITY_TOKEN`, an OIDC JWT. The JWT from installation will have expired by the time you rotate the tunnel token, so mint a new one according to the federation provider guide for your environment. This design involves no API token, so there is none to revoke.

*Invalidation of the tunnel token.* Without programmatic access, clicking **Rotate token** in the Claude Console ends the old token's validity immediately. A host still holding the old value cannot reconnect if its cloudflared container restarts after a crash or reboot. Give each host the new value and run `docker compose up -d cloudflared` without delay.

*Loss of the variable.* A valid token can still be missing. The compose file reads `TUNNEL_TOKEN` from the host environment and has no fallback value, so every new shell and every reboot calls for another export before Compose commands. In the programmatic flow that is:

```bash
export TUNNEL_TOKEN=$(sudo cat data/tunnel-token)
```

*Expiry of the server certificate.* Renewal before the end date is your responsibility. With programmatic access, it can be scheduled from `mcp-tunnel/`:

```bash
docker compose run --rm setup renew-cert --output=dir:/data --renew-before=720h
```

Runs that find more than 30 days of validity do nothing, so a fixed schedule is safe.